Nicolás Loeff, CTO of BrainLogic, the startup behind the Zapia assistant, offered a prediction in Anthropic's case study: "AI will help people in remote regions without access to most services but with a cell phone connection." He expected such people to talk to a personal AI assistant about their problems and get responses in their own dialect and cultural context. Loeff also said AI has the potential to democratize high-quality services across Latin America, regardless of location or economic status.